**I keep seeing "Splice MCP Server" mentioned on the Claude marketplace. I make beats as a hobby, so I'm curious: who is it for, and where do the sounds come from?**

It is aimed at music creators. According to Splice's Claude marketplace listing, the Splice MCP Server provides access to discovery and ideation tools, and those tools draw on what Splice calls its extensive catalog of royalty-free samples. Discovery shows up in the Describe a Sound (Beta) tool, which searches the catalog through natural language. Ideation shows up in the Create tool, which builds stacks of complementary sounds that Splice says can inspire a next project. In both cases the sounds come from Splice's own sample catalog.